The `earlierNames` value tells `helm upgrade` which name your server's Kubernetes Deployment has in self-hosted Claude Managed Agents. It's required when you upgrade from 0.15.0 or earlier, and it goes in the server values file, `cma-server-values.yaml`. Use `true` for a Deployment named `cma-onprem` and `false` for one named `cma-server`. For a `cma-onprem` Deployment:

```yaml
earlierNames: true
```

Leave the setting in place for later upgrades. When it's `true`, your commands need the earlier object names.